**Q: We don't have a legal research tool connected yet. I assume that means regulatory-legal won't run at all?**

It will run. The plugin in Anthropic's claude-for-legal repository works with or without a research tool, though its README advises connecting one first because the citation guardrails depend on it. Without a research tool, two things happen: every cite is tagged `[verify]`, and the reviewer note above each deliverable records that sources weren't verified. With a research tool connected, the plugin does more of the verification for you.